The (+) button in Claude's chat bar opens a way to browse files and upload a spreadsheet, such as an XLSX revenue model. Dragging and dropping the spreadsheet into the chat box area is the alternative, and any additional data files to be analyzed can be added along with it. Once the spreadsheet is uploaded, Claude can read its formulas and trace cell references directly.